**Q: First time working with this. We created user profiles for our EFS customers. How does a request to Claude get tied to the right one?**

Through the user profile's ID, which you send on each request. When you provide Enterprise Frontier Safeguards (EFS) to your end customers, creating the profiles is only part of the setup. Each request also carries the ID of the profile it belongs to, and that is how the request is attributed.

Which ID you send follows the offering's classification. For a promptable offering, use the end customer's own profile and never a shared one. For a non-promptable offering on Claude Platform, the shared profile marked as non-promptable covers the end customers, apart from those who must be eligible, whose requests go under their separate profiles.